Which header authenticates a cURL request to Claude's Messages API? Look at the credential you set up. If you ran `ant auth login` with the `ant` CLI, you have an access token, and it is sent as a bearer token:

```bash
-H "Authorization: Bearer $(ant auth print-credentials --access-token)"
```

If you created an API key and exported it as `ANTHROPIC_API_KEY`, the key has a header of its own, named `x-api-key`:

```bash
-H "x-api-key: $ANTHROPIC_API_KEY"
```